Safety Cases refer to the related Transcripts (readable copies of prompts and responses) without containing any prompt or response themselves. In Enterprise Frontier Safeguards (EFS, in beta), a Safety Case carries identifiers plus details such as its status, timestamps, policy categories, and any enforcement action taken. It belongs to Safety Correspondence, along with Safety Notices and your Safety Case Responses, and none of those three ever holds prompts or responses.